`fingerprint` is a read-only string attribute on each entry in the `items` list of `anthropic_beta_tunnel_certificates`, the Anthropic Terraform provider's data source for a tunnel's certificates. Its value is the SHA-256 fingerprint of the certificate, computed over the certificate's DER encoding and written in lowercase hex.

```hcl
data "anthropic_beta_tunnel_certificates" "example" {
  tunnel_id = "tnl_..."
}

output "fingerprints" {
  value = data.anthropic_beta_tunnel_certificates.example.items[*].fingerprint
}
```